**Ordering advice ahead of planning tools**

When an agent keeps its steps in a todo list or similar planner tool, the stronger model's plan should arrive before that tool is filled in. On the Claude Messages API this ordering is set by prompting: instruct the executor model to call the beta advisor tool first, naming whichever planner tools the agent exposes. Anthropic's suggested system prompt already encourages an early advisor call, and this extra funnel-in sentence is yours to add.